Writing a cache entry that later rounds cannot read is wasted work, and the commerce-agents reference agents avoid it by skipping the rolling conversation breakpoint in certain rounds: the capped final round, which runs with `tool_choice` set to `none`, and, on a model before 5.5, an opening round that a grounding rule forces. System text and tools are still read from cache there. Only the messages span is affected, because it is keyed by `tool_choice` and no `auto` round would read an entry made under either condition. The logic sits in `build_request_messages` and the loops' `rolling_breakpoint=` argument.